**Q: I've used the Anthropic Terraform provider for a while and I'm now reading vault credentials with it. Where in the results is a credential's authentication setup, and how is it organized?**

Look at `items.auth`. The `anthropic_beta_vault_credentials` data source of the public-beta `anthropics/anthropic` provider returns a vault's credentials in an `items` list, and each item's `auth` attribute holds that credential's authentication configuration. It has three nested attributes, all read-only: `environment_variable`, `mcp_oauth` and `static_bearer`. Under `environment_variable` are `secret_name`, `injection_location` and `networking`. Under `mcp_oauth` are `mcp_server_url`, `expires_at` and `refresh`. Under `static_bearer` is `mcp_server_url`, a Sensitive String giving the URL of the MCP server the credential authenticates against.